# Troubleshooting: a Claude API telemetry destination is disabled

**Symptom.** Your OpenTelemetry collector no longer gets spans from the Claude API, and the `TelemetryDestination` object shows `state.type` as `disabled`.

**What it means.** An `enabled` destination receives the spans of the workspaces it covers. The API delivers nothing to a `disabled` one, and spans produced during that time aren't delivered later.

**Diagnosis.** Read `state.reason`, a read-only field that tells whether a caller or the API disabled the destination.

```json
"state": { "type": "disabled", "reason": { "type": "redirect" } }
```

| `reason.type` | Cause |
|---|---|
| `caller` | An update set `state` to `disabled`. |
| `redirect` | The endpoint answered a delivery with a 3xx status. |
| `sustained_failure` | Deliveries kept failing, with no success in between, for longer than a threshold. |
| `invalid_address` | Deliveries failed past the same threshold, and the most recent failed one hit an invalid address. |

A `redirect` needs no history of errors. The API never follows redirects, and one 3xx answer disables the destination at once.

The threshold behind the last two reasons is configured by Anthropic and isn't part of the API contract.

For `invalid_address`, check what DNS returns for the endpoint's hostname. An address is invalid when the DNS answer says the hostname doesn't exist or has no address, or when the address isn't publicly routable or is reserved, as loopback, link-local, private-network and cloud-metadata addresses are. The API doesn't connect to such an address, and it retries the delivery a bounded number of times, as it does after a timeout. A DNS lookup that times out or meets a server failure counts as a temporary DNS failure, not as an invalid address.